Five kinds of information are pulled for every account a prospective client holds. The first is the account's type or registration, such as 401(k), IRA or brokerage, plus the custodian or provider when shown. Next come holdings, recorded by ticker or fund name, shares or units, current value and, where present, cost basis. The rest are the fees visible on the statement, the statement or export date, and noted restrictions like vesting or employer plan in-service withdrawal rules. Together they form the per-account extraction schema of prospect-intake, a skill in Anthropic's Claude for Financial Advisors plugin.